**Taking a Claude flowchart to other platforms**

Once Claude has drawn a flowchart as an artifact, a team may want to edit it together, embed it in their docs or move it to another platform. That calls for an editable format, a shareable link and portable code. A connector such as Mermaid Chart lets Claude supply all three. A follow-up prompt can ask Claude to convert the artifact flowchart to Mermaid.js format using the Mermaid Chart connector, and request an editable playground link plus the raw Mermaid code.